**The egress-lockdown check in the Claude Agent SDK Kubernetes cookbook**

The egress-lockdown check in the Claude Agent SDK Kubernetes hosting cookbook tests whether an agent pod is blocked from outside hosts. It stores the name of the first pod labelled `role=agent`, then runs Python inside that pod with `kubectl exec`, setting a socket timeout of 5 and connecting to `example.com` on port 443. Python's `socket` module does the job because the agent image is slim and has no curl.

```bash
AGENT_POD=$(kubectl -n claude-agent get pods -l role=agent \
  -o jsonpath='{.items[0].metadata.name}')

kubectl -n claude-agent exec "$AGENT_POD" -- python3 -c \
  "import socket; socket.setdefaulttimeout(5); socket.create_connection(('example.com',443)); print('REACHED — policy NOT enforcing')"
```